Halfway through a form that the vendor of her company's meeting-notes tool asked her to complete, a developer at a language-learning app adds an AWS account. A question appears about who the account serves. She is tempted to pick either answer and correct it tomorrow.

The form is the application for Enterprise Frontier Safeguards (EFS, in beta) in Anthropic's Verification Portal. When an applicant links a cloud account there, the portal can ask whether it's for internal use or customer use, and changing that answer later can take a support request. A guess is therefore costly to repair. The product team can say whether people outside the company use a product built on Claude, so she should ask them before she starts. The distinction matters because EFS is for internal use only, unless Anthropic approves the company to offer it to customers.